`zak`, `tk`, `userEmail` and `obfToken` are the authentication parameters of `ZoomMtg.join()` in the Zoom Meeting SDK Web Client View, all strings. `zak` is the host's Zoom Access Key, required when starting as host. `tk` is the registrant token, needed when registration is required. `userEmail` is required for webinars. `obfToken` is the App Privilege Token, required from March 2026 onward. The Zoom plugin's `zoom-meeting-sdk-web-client-view` skill warns that passing undefined for some optional fields can cause runtime join errors, so it adds them to the join options object conditionally:

```javascript
if (userEmail) joinPayload.userEmail = userEmail;
if (tk) joinPayload.tk = tk;
if (zak) joinPayload.zak = zak;

ZoomMtg.join(joinPayload);
```